A paging loop for Anthropic's Compliance API needs a different exit test for sessions than for other lists. On the local and remote session endpoints, the last page is the one where `next_page` comes back as `null`, and no separate flag is included. Other paginated endpoints, whether they use cursors or page tokens, announce the end through a field named `has_more`.